Picture one Google Cloud project holding two workspaces, with a self-hosted worker meant to serve only the first. With Claude Managed Agents (beta) on Claude Models on Google Cloud (Anthropic managed), the split between those workspaces places no limit on that worker's reach. The cause is the worker's IAM role, which is in force for the second workspace as much as the first, and for any other workspace the project contains.